Once an eval of a Claude app has graded its examples, the chat message about it stays brief: a single headline line and a file to open. Listing every case, prompt and score in the conversation is avoided, though one or two cases may be mentioned if they deserve the user's attention first. The file whose path the `claude-api` skill's `/claude-api build-eval` workflow provides is `report.html`.